Kofi has spent three hours with Claude Code planning a database migration when a critical memory usage warning appears, the one shown after a session's heap memory passes 2.5GB. He doesn't want to quit, fearing he'll have to re-explain everything, so he starts copying the chat into a notes file.

The copying isn't needed. To free the memory, he restarts Claude Code and resumes with this command:

```bash
claude --continue
```

It picks the conversation up in a fresh process, so he gets the memory back and carries on with the migration plan.

A second option depends on his display mode. Outside fullscreen rendering, running `/compact`, which reduces context size, also frees memory. If Kofi is using fullscreen rendering, the restart with `claude --continue` is the remedy to use. The warning disappears when memory use drops back below 2.5GB.